Hybrid search results in the Claude Cookbook's September 13, 2024 contextual retrieval guide always carry scores of 1, 1/2, 1/3 and so on, whatever the weights were. The weighted sum of semantic and BM25 ranks decides only the order: highest first, ties settled by `doc_id` and `original_index`, cut to the top `k`. Once that order is fixed, the Python code reassigns every value:

```python
chunk_id_to_score[chunk_id] = 1 / (index + 1)
```

The `score` field returned by `retrieve_advanced` should therefore be read as final rank, not as the fused weighted sum.